**Effort level changes and the Claude Code prompt cache**

Effort level is a Claude Code setting that affects what stays in the prompt cache. On most models each effort level has its own cache, so changing it mid-session makes the next request read the entire conversation history with no cache hits. Claude Code asks you to confirm the change first while the cache is still warm. Fable 5.1 and later, Opus 5.5 and later, Sonnet 5.5 and later, and Haiku 5.5 can keep the cache across an effort change, depending on your setup.